Step 7 of `/legal-clinic:client-intake`, in Anthropic's claude-for-legal legal-clinic plugin, is the deadline handoff. Whenever an intake surfaces a deadline, the output must include a copy-paste-ready block for the plugin's deadlines skill, which opens with this command:

```
/legal-clinic:deadlines --add
```

Qualifying deadlines include an answer due, a hearing, a statute-of-limitations cutoff, a cure period, a filing or notice window, an ICE check-in, a removal hearing, an eviction court date and a protective order renewal. The block is "a required deliverable, not a suggestion." If the intake surfaces no deadline, the section is omitted and none is fabricated.